Typing on a kitchen tablet is awkward, so the team behind a restaurant prep-list app has a plan: the tablet shows a scannable code, the chef logs in to Claude on a phone, and the tablet waits until it hears that the login succeeded.

Sign in with Claude carries a warning that rules this design out. When an app waits for the result of the sign-in, as desktop, mobile and CLI apps do, the sign-in has to be completed on the device that runs the app. Otherwise, someone else can be signed in as your user.

For the prep-list app, that means the chef visits `https://auth.claude.com/oauth/authorize`, signs in to Claude and approves the app on the tablet itself, and the phone has no part in it. Sign in with Claude is a Beta Service, so its endpoints, parameters and behavior can change.